**What's eating my context window?**

*Claude Code session feels stuffed. How do I see what's taking the space?*

Run `/context`. It draws current context usage as a colored grid and shows optimization suggestions for context-heavy tools, memory bloat, and capacity warnings. If the conversation has exceeded the context window, the output includes a warning that says how far over the limit you are and which command frees space.

In fullscreen mode, Claude Code collapses the per-item breakdown so that the grid stays visible. Pass `all` to expand it:

```
/context all
```